An engineering lead has to justify the work of moving her learning app to a newer model, and her director wants evidence that users notice such upgrades.

StudyFetch, an education company whose platform runs on Claude, reported that its users did. Anthropic's case study says the team saw a significant increase in user satisfaction after upgrading to Claude 3 Haiku, with higher user satisfaction ratings serving as the sign of better response quality. The improvements with Claude 3.5 Sonnet were described as even more dramatic. CEO and co-founder Esan Durrani said, "When we tested Claude 3.5 Sonnet, it was immediately clear—this was the most accurate model we'd ever seen." She can cite both upgrades as one company's experience. The case study supplies no numbers for either gain, and the accuracy judgment is Durrani's, from his team's testing.